A support manager learns from an annoyed customer that a guide still points to an API address the engineers replaced long ago. She asks whether software could catch such mismatches. Mintlify, a developer documentation platform, runs an automated documentation maintenance agent with Claude for this purpose. According to Anthropic's Mintlify case study, the agent monitors code repositories and watches for drift, meaning a gap between the code and the docs, such as an API endpoint that has changed while the documentation still references the old version. When it detects drift, it automatically generates a pull request. One Mintlify enterprise customer reported 43 outdated code examples identified and fixed in the first month alone. The case study said those issues would otherwise have gone unnoticed and potentially generated support tickets.